Two origins are possible for a `memory_store.created` webhook in Claude Managed Agents. The new memory store may be one that you created, or it may be the product of an Anthropic-operated process that cloned one of your existing stores. A handler for this type therefore cannot assume that a request from your own application caused the event. The payload is thin, carrying the event type and resource IDs, so fetch the store to see its current state.